Ingrid works for a company that looks after Zoom for several client businesses, each set up as a sub account. She found a permission whose description mentions managing those clients' text messages, and she assumes it lets her tool send texts as well.

The API list does not back that assumption. The permission is `phone_sms:master`, one of Zoom's classic OAuth scopes recorded in `classic-scopes.md` in the Zoom plugin of Anthropic's `knowledge-work-plugins` repository. Its description reads "View and manage all sub accounts' Zoom Phone SMS information", yet all four of its associated APIs are Get calls: Get user's SMS sessions, Get account's SMS sessions, Get SMS by message ID, and Get SMS session details.

Post SMS message is not listed under `phone_sms:master`. Among the SMS scopes, that API appears under `phone_sms:write` and `phone_sms:write:admin`. Ingrid can plan on `phone_sms:master` for retrieving sub accounts' SMS.